The integration tests at Farah's logistics startup open a signed token and branch on a `role` value stored inside it. The same token also carries an `api_key` value that she doesn't want sandboxed commands in Claude Code to read. She needs one field hidden and the others intact.

The `maskClaims` field does this. It belongs on a `mask` entry in Claude Code's `sandbox.credentials.envVars`, requires `decode`, and is an array of at least one claim name. Claude Code masks only the named top-level payload claims of the JSON Web Token (JWT) and rebuilds the token around the modified payload, so the other claims stay readable.

```json
{
  "name": "SERVICE_JWT",
  "mode": "mask",
  "decode": "jwt",
  "maskClaims": ["api_key"]
}
```

Spelling matters here. When no named claim matches, the variable passes through unmasked with a warning. Farah keeps the entry in her user settings, `~/.claude/settings.json`.